**Four older models, one set of request changes for Claude Sonnet 5.6**

Claude Sonnet 4.6, Claude Sonnet 4.5, Claude Sonnet 4, and Claude Haiku 4.5 all need the same request edits before their code runs on Claude Sonnet 5.6.

| Old request setting | What to do |
| --- | --- |
| Thinking budget | Set an effort level |
| Forced tool use | Use `auto` and strict tools |
| Sampling parameters, such as `temperature` | Remove them |

Code from these four models also replays stored conversations through the account that produced them.